**Should my script retry a create that returns `workspace_created_incomplete`?**

*Our provisioning script retries any failed Claude Admin API call. While creating a workspace with Enterprise Frontier Safeguards customer-owned storage, it hit `workspace_created_incomplete`. Retry as usual?*

No, exclude that error from your retries. The workspace exists already, and repeating the create would give you a second one.

Do what the response's message says instead. Usually it tells you to update the existing workspace, whose ID is in `error.details.workspace_id`. Since that's only the usual instruction, read the message each time. There's a special case in Enterprise Frontier Safeguards (beta): when an organization with Legacy Zero Data Retention (ZDR) is told to update, it should archive that workspace and create a new one.